"Convert this spec document into a backlog with an Epic and child tickets" is one sample request for working with Atlassian products from Claude Code. Others are "Search our Confluence for documentation about the authentication system", "Create Jira tasks from these meeting notes" and "Generate a weekly status report for the Engineering project and publish to Confluence". Prompts like these are given once an Atlassian Cloud account has been connected. They are the examples offered in the Claude marketplace listing for the Atlassian MCP plugin.